A corporate treasurer is weighing a long contract with a large supplier. He asks what he could learn about the company beyond its balance sheet: who owns and runs it, how a rating agency views it, and what executives said on recent calls.

Moody's Credit MCP, a listing on the Claude marketplace, combines several kinds of input that speak to these questions. The first is entity information, such as financials, ownership and management. The second is the proprietary ratings and research of Moody's Ratings. The third is probability of default metrics, which estimate how likely a company is to fail to pay its debts.

According to the listing, all of these are enhanced by unstructured data like company filings, earnings transcripts, news and macroeconomic trends. For the treasurer, earnings transcripts are the category that holds what executives said on their calls.